**Q: What are my cache-friendly options for nudging Claude after each tool call, with and without betas?**

The Claude API has one form for each case. With the beta `mid-conversation-system-clear-at-2026-08-21`, on models and platforms that support mid-conversation system messages, append a new turn-scoped system message after each `tool_result` message:

```json
{"role": "system", "content": "<reminder>", "clear_at": "next_user_message"}
```

Without the beta, add a `text` block after the `tool_result` blocks inside the same user message. In both forms, earlier copies stay in the history, because deleting them breaks the cache from that point.

On Claude Sonnet 5.5, send neither form after every tool result, as it can ignore them. Claude Opus 5.6 might ignore a system message following tool results unless it names its source, for example "This app received the following while you were working."